**Q: Foreign geometry showed up in the Fusion document during rfq-to-quote. Now what?**

The design step fails for that line. In the rfq-to-quote skill of the Claude for Manufacturing plugin, step 7 builds an internal estimating model for each line in a new Autodesk Fusion document, with a document-integrity check before and after. If foreign geometry appears in the document, step 7 fails for the affected line and the skill has Claude ask you to restart Fusion. The skill's instruction is never to build on top of the foreign geometry.